**Briefing: The Enterprise AI Transformation Guide for Retail**

**What it is.** The Enterprise AI Transformation Guide for Retail is an Anthropic guide, published on claude.com and listed as a 34-minute read. It is addressed to retail leaders and presents a structured approach to adopting AI.

**Where the approach came from.** Anthropic says it developed the approach while working alongside retail leaders like Shopify, L'Oréal, and Lotte Homeshopping.

**The problem it describes.** According to the guide, retail leaders face intense pressure, and it names three causes:

- Margins are razor-thin.
- Amazon and digital-native brands, meaning brands that originated online, are elevating expectations for customer experience.
- Customers demand instant gratification with personalized service.

**The approach it recommends.** Anthropic divides the work into three parts:

1. *Lay the foundation.* The foundation consists of stakeholder alignment and governance.
2. *Launch strategic pilots.* A pilot is a limited trial project, and the guide calls for pilots designed for quick, impactful wins.
3. *Scale what works.* The retailer expands what has succeeded and builds organizational capability at the same time.

**How the parts relate.** In the order that the guide gives them, alignment and governance come first, pilots come second, and scaling comes last. The third part carries two tasks at once, because the guide pairs scaling with the building of organizational capability.